**Configuration review: what agents can read, follow and be granted**

This review covers a proposed settings file for a self-hosted Claude Managed Agents server.

```yaml
agent_identity:
  wag:
    authorization_servers:
      - issuer: https://auth.example.com
        urls:
          - https://mcp.example.com
        allowed_step_up_scopes:
          - tickets.write
git:
  repository_skills: false
web_tools:
  allowed_domains:
    - example.com
  blocked_domains:
    - ads.example.com
```

**The web tools are now on.** The file never sets `web_tools.enabled`, which decides whether agents can use `web_search` and `web_fetch`. Its default is `false`, but setting any other `web_tools` key changes the default to `true`. Write `enabled: false` if the tools should stay off.

**Remove one domain list.** Set `web_tools.allowed_domains` or `web_tools.blocked_domains`, not both. The first names the only domains that agents can read through the web tools, and the second names domains that no agent can read. An allowed entry covers its subdomains, so `example.com` includes `ads.example.com`. If page size matters, `web_tools.max_content_tokens` caps the tokens of one fetched page that `web_fetch` returns to the model, and it has no default.

**`repository_skills: false` isn't a block.** An agent can follow skills in the `.claude/skills` directory of its session's repositories, so everyone with commit access there can instruct it. The setting, `true` by default, controls only whether the server tells the agent to look in that directory. An agent that lists the repository's files can still find a skill and follow it.

**Confirm the step-up scope.** The `authorization_servers` entry configures workload authorization grants, where an OAuth authorization server issues the agent's access token. `allowed_step_up_scopes` names values beyond the credential's scope that an MCP server can ask for with an `insufficient_scope` error. If the authorization server permits it, any MCP server under this entry can add `tickets.write` to any agent's token without a person's approval.